A graduate student writing about AI safety wanted to know what happens to the failures a company finds when real people use its browsing agent. Anthropic described its plan in August 2025 when it announced the Claude in Chrome pilot, a test of an extension that lets Claude act in the browser. It said it would use insights from the pilot to refine its underlying models and its prompt injection classifiers, systems built to detect suspicious instruction patterns such as commands hidden in web pages or emails. By uncovering real-world examples of unsafe behavior and new attack patterns not present in controlled tests, Anthropic planned to teach its models to recognize the attacks and account for the related behaviors. It also planned to ensure that safety classifiers would pick up anything the model itself missed.